**Managing Claude Managed Agents in Terraform with an organization-scoped key**

To manage Claude Managed Agents resources through the Anthropic Terraform provider on the Claude API with a personal or service account key that is scoped to the organization, name a workspace in the provider block. The argument that lifts the restriction is `workspace_id`, and the key then acts in that workspace:

```hcl
provider "anthropic" {
  organization_id = "00000000-0000-0000-0000-000000000000"
  workspace_id    = "wrkspc_00000000000000000000000"
}
```

Service accounts, workspace service accounts and federation resources stay out of such a key's reach. Managing workspaces with it depends on the key's user or service account holding the admin organization role.